An online language school runs its tutoring app and its essay grader in two Claude Platform workspaces, and both write to the same Amazon S3 bucket. The admin has created and connected a replacement bucket and now needs both workspaces to use it.

The bucket is customer-owned storage for Enterprise Frontier Safeguards (EFS), which is in beta, and the choice of bucket is made per workspace. In the Claude Console, the admin repeats these steps in each workspace that uses the old bucket:

1. Select the new bucket under **Sealed Safety Data storage**.
2. Look at the second setting, **Safety Case and Transcript storage**. If it also uses the old bucket, select the new bucket there too.
3. Save.

For the school, that means doing this twice, once in the tutoring workspace and once in the grading workspace, and checking both storage settings each time.